A data analyst, Lucien, runs a TypeScript script against Claude on Google Cloud from his laptop. Each morning he copies a fresh Google access token into a file, and the script breaks whenever that token goes stale.

The copying is unnecessary with `@anthropic-ai/google-cloud-sdk`, the SDK for Claude Models on Google Cloud (Anthropic managed). Once Application Default Credentials (ADC) are set up, the `AnthropicGoogleCloud` client fetches a Google bearer token and refreshes it on its own. One way to set up ADC is:

```bash
gcloud auth application-default login
```

After that, the client needs no auth options at all:

```ts
const client = new AnthropicGoogleCloud({
  project: 'my-gcp-project',
  workspaceId: 'wrkspc_...',
});
```

ADC is the last step in the precedence, so it applies only when no `bearerTokenProvider`, `googleAuth` or `authClient` is passed.